Claude for Financial Advisors is an Anthropic offering that connects to four kinds of systems: custodian, portfolio, planning, and CRM (customer relationship management). It has a plugin that covers onboarding, meeting prep, portfolio reviews, proposals, and compliance reviews. Anthropic says that review steps and an audit trail are built into the plugin.